**Routing a mixed attachment list entry by entry**

A single page of claude.ai project attachments can mix uploads and text documents, as in these abbreviated entries from the Claude Compliance API for Claude Enterprise organizations:

```json
[
  {"filename": "dashboard_mockup_v1.pdf", "type": "project_file"},
  {"filename": "requirements.md", "type": "project_doc"}
]
```

The PDF's content comes from Download file content, which also covers images and spreadsheets. The plain-text document's content comes from Get project document content. Any code that walks List project attachments results has to make this choice per entry, and the field it branches on is `type`.